**A promise that has to survive a reboot**

A product manager at a SaaS vendor wants to spare large customers from renewing their alert registrations often, so she asks engineering to let registrations last for weeks or indefinitely. The vendor's MCP server currently holds registrations only in memory.

Under the MCP Events extension (SEP-3415, created 2026-10-05, status Final), that request carries an obligation. A server that grants long or no-expiry TTLs (lifetimes) on webhook subscriptions MUST retain those subscriptions for the lifetime it granted, including across server restarts. In-memory state suits only short grants, where clients resubscribe at their next refresh.

Before returning a distant `refreshBefore`, or `null` for no expiry, from `events/subscribe`, the team needs storage that outlasts restarts for the event name, arguments, callback URL, secret and derived `id`. Until then, the server can answer a `ttlMs: null` request with a finite `refreshBefore`.